ga4-paid-traffic-quality belongs to the Google Analytics Skills by PaidSync.ai plugin in the Claude marketplace. Its job is to find paid traffic that Google Analytics 4 (GA4) shows as wasted. It looks at paid sessions by source, medium, campaign and landing page and picks out those with low engagement or no key events. The skill also looks for bot-like bursts of traffic and for campaigns that GA4 cannot name.